The Final assessment quiz is the last of 9 quizzes in the Claude Academy course "Claude with Google Cloud's Vertex AI", where it appears as "Quiz 9 of 9". Its listed duration is 20 minutes. It comes right after the "Quiz on agents and workflows", and the completion badge follows it. The other eight quizzes each close one of the course's eight topic modules.